A site reliability engineer's team already runs an OpenTelemetry collector and wants it set up as a place for their Anthropic organization's telemetry to go. First he needs to see whether anyone has already registered something for the production workspace.

The Claude API calls these telemetry destinations, and one path handles both jobs:

```
GET  /v1/organizations/telemetry_destinations
POST /v1/organizations/telemetry_destinations
```

`GET` (List Telemetry Destinations) lists the organization's destinations, newest first. Optionally it returns only those that cover given workspaces, which lets him narrow the list to the production workspace. `POST` (Create a Telemetry Destination) registers an OpenTelemetry destination for the organization. If the filtered list shows nothing suitable, he registers the team's collector with the `POST` call, and it then counts among the organization's destinations.